Two developers at a media company both say they "call Claude on Google Cloud", yet their scripts look nothing alike, and their new hire Wen can't decide which to copy.

Each is following one of two Claude Messages API request shapes. The Google managed one calls `aiplatform.googleapis.com`, puts the model in the URL and sends `"anthropic_version": "2026-10-21"` in the body:

```
https://aiplatform.googleapis.com/v1/projects/$ANTHROPIC_VERTEX_PROJECT_ID/locations/global/publishers/anthropic/models/claude-opus-5-5:rawPredict
```

The Anthropic managed one calls `claude.googleapis.com`, sends the header `anthropic-version: 2026-10-21` and puts `"model": "claude-opus-5-5"` in the body:

```
https://claude.googleapis.com/v1/projects/$ANTHROPIC_GOOGLE_CLOUD_PROJECT/locations/global/workspaces/$ANTHROPIC_GOOGLE_CLOUD_WORKSPACE_ID/invoke/v1/messages
```

Wen can tell them apart by the ending: `:rawPredict` means Google managed, and `/invoke/v1/messages` means Anthropic managed. She asks which one her project uses, then takes its endpoint, version placement and model placement together.